# Three help-desk tickets about the Claude Compliance API, with replies

**Ticket 1: "Our Admin key reads the Activity Feed but gets a 403 on roles and groups."**

Reply: The organizations, roles, groups, effective-settings and Security posture endpoints accept `read:compliance_org_data` or `read:org_audit`, and they return `permission_error` otherwise. Your key (`sk-ant-admin01-...`) came from the Admin keys page in the Claude Console, and keys made there cannot hold `read:compliance_org_data`. Create a Compliance Access Key (`sk-ant-api01-...`) with that scope selected. An existing Compliance Access Key that was created without it fails in the same way and also needs replacing.

**Ticket 2: "Deleting a project file returns 403, yet the message lists no missing scope."**

Reply: A scope failure on a delete shows `Got:` followed by `Needed:` and the scope that the endpoint requires. If the file belongs to a project in the new projects experience, there is a second possibility: organization settings refused the delete. That 403 applies to project deletes as well as file deletes and has nothing to do with scope. It usually arrives with an error code, so inspect `error.details.error_code`, and keep the `request-id` response header in case you escalate to support.

**Ticket 3: "A flagged message read gives 401. Which API key should we rotate?"**

Reply: Possibly none. Your request authenticates with an access token, and a flagged message read sent that way uses no API key. The 401 indicates that the token is invalid, has expired or was revoked, so the token is the thing to investigate.